Download in the Claude Files API, called as `client.files.download(file_id)` in the Python SDK, works for one group of files only: those created by the code execution tool or by skills. Files that a user uploaded cannot be downloaded. They can still be listed, inspected with `client.files.retrieve_metadata`, referenced by `file_id` in messages and deleted. The Files API is out of beta and is not available on Amazon Bedrock or Google Vertex AI.